A Claude key alone is not enough to run the retrieval-augmented agent from "Claude RAG agents with LangChain v1", the Claude Cookbook tutorial of March 14, 2024. Embeddings come from Voyage AI and vector storage from Pinecone, so each of those services needs its own API key as well, for a total of three. The Python notebook assigns them to plain variables near the start:

```python
# Insert your API keys here
ANTHROPIC_API_KEY = "<YOUR_ANTHROPIC_API_KEY>"
PINECONE_API_KEY = "<YOUR_PINECONE_API_KEY>"
VOYAGE_API_KEY = "<YOUR_VOYAGE_API_KEY>"
```